**A late instruction that lands at the start**

An interview-practice coach adds a developer message after the fifth question, telling the model to become tougher from then on. When the app calls Claude through an official OpenAI SDK, that instruction does not keep its place in the conversation.

The OpenAI SDK compatibility layer for the Claude API hoists system and developer messages. Wherever they appear, it collects them all and joins them with a single newline (`\n`) between them. The combined string becomes the top-level `system` field, ahead of every message. Claude therefore receives the opening persona and the "be tougher" line together as one system prompt, with nothing tying the second to question five.

To add system instructions partway through a conversation, the developer should use mid-conversation system messages in the native Claude API.